Having just connected her file storage to Claude, an operations assistant named Noor stares at the empty message box, unsure what kind of thing she is supposed to type.

The marketplace listing for the Dropbox plugin for Claude offers five example requests, all in plain language:

- "Find the Q4 planning deck in Dropbox."
- "Summarize this Dropbox file and tell me when it was last modified."
- "Create a shared link for the Launch folder."
- "Create a Dropbox file request for vendor invoices."
- "Review duplicate exports in this folder and ask before deleting anything."

A file request is a Dropbox feature for collecting uploads. The final example puts a condition inside the request itself, telling Claude to ask before any deletion. Noor can substitute her own file and folder names into any of the five.